Before changing a switch that controls a pricing banner, an on-call engineer at an online bookstore asks what else might move with it. Other switches may depend on it, it may depend on others, and a running test may be tied to it. The GrowthBook Skills plugin, listed in the Claude plugin marketplace, includes a dependency graph skill for this question. According to the listing, the skill traces a feature flag's prerequisites, its reverse dependencies (flags that rely on it) and its linked experiments, in order to assess blast radius, meaning how far a change would reach, before changes are made. She first sets up her GrowthBook API credentials with `/growthbook:gb-setup`. To visualize the flag dependencies she then runs:

```
/growthbook:flag-graph
```